**Spaces or a tab in the `mnt` entry?**

My Mac has no `/etc/synthetic.conf` yet. I was going to open an editor and type `mnt`, a space and a path, to get memory stores working with a self-hosted Claude Managed Agents worker.

**Answer:** The two columns need a tab between them. This command writes one with `\t` and creates the file when it's missing:

```bash
printf 'mnt\tSystem/Volumes/Data/mnt\n' | sudo tee -a /etc/synthetic.conf
```

It prints the line that it adds. The entry maps the name `mnt` to the directory that holds `memory`, so macOS can create `/mnt` as a symbolic link to it. Run the command a single time, because every run appends another line. Memory stores in self-hosted sandboxes are in beta on the Claude API.